Three tools with `status` in their names appear in the tool list of a Claude plugin for Hyperliquid perpetual futures strategies: `keel_ownership_status`, `keel_plan_status` and `keel_status`. The same list holds `keel_doctor`, `keel_feedback` and `keel_help`. These six sit alongside tools named for backtests, components, the library and strategies, and they are all part of Keel, as shown on its Claude marketplace page at claude.com/marketplace/plugins/keel.